Months after joining a safeguards beta on Claude Platform on AWS, a toy manufacturer creates another organization for a packaging-copy tool and links it to the same Verification Portal profile. Its developer expects a clean slate, and the corporate parent asks whether activity recording now reaches its other subsidiaries.

The recording comes from the Compliance API, which turns on when an organization accepts the terms for Enterprise Frontier Safeguards (EFS), a beta. An organization linked to the Verification Portal profile after acceptance can get the Compliance API too, so the new one may not start without it. In a Claude Console organization that has EFS, the customer can't turn it off. The parent's answer is no: the Compliance API doesn't spread from a Claude Console organization to its parent organization or to the other organizations under that parent.